**What reference docs come with the scvi-tools skill in the Bio-Research plugin?**

Twelve files, all in the skill's `references/` folder in Anthropic's knowledge-work-plugins repository. Nine are tied to a model or workflow:

- `scrna_integration.md`: scVI/scANVI batch correction
- `atac_peakvi.md`: PeakVI for accessibility
- `citeseq_totalvi.md`: totalVI for protein+RNA
- `multiome_multivi.md`: MultiVI for RNA+ATAC
- `spatial_deconvolution.md`: DestVI spatial analysis
- `label_transfer.md`: scANVI reference mapping
- `scarches_mapping.md`: query-to-reference mapping
- `batch_correction_sysvi.md`: advanced batch methods
- `rna_velocity_velovi.md`: veloVI dynamics

The remaining three are general. `environment_setup.md` covers installation, GPU and version info, `data_preparation.md` explains how to format data for any model, and `troubleshooting.md` collects common issues and their solutions.